**The Zoho PageSense MCP connector is read-only, correct? Reports in, no changes out?**

No, it can do more than read. With the required permissions, the Zoho PageSense MCP connector, the integration on the Claude marketplace that links AI assistants to Zoho PageSense, can manage experiments and personalization workflows. Its listing says the purpose of this is to improve website engagement and conversions. The condition matters, because the listing ties this management ability to having the required permissions. The connector does have a reading side too: it can access insights from experiments, heatmaps, funnels, polls, and visitor analytics. Experiments therefore appear on both sides, as something it draws insights from and, given permissions, something it manages.